**I'm writing one Python wrapper around Claude API calls that records the request ID every time. Is there a single place to read it?**

No, the location depends on how the call ended. The request ID is the unique value from the `request-id` response header. When the request succeeds, read it from the response, which in the Python SDK is `_request_id`:

```python
client = anthropic.Anthropic()

message = client.messages.create(
    model="claude-sonnet-5",
    max_tokens=1024,
    messages=[{"role": "user", "content": "Summarize this changelog"}],
)
print(f"Request ID: {message._request_id}")
```

When the API returns an error response, read it from the SDK error instead, where the Python name is `request_id`, with no leading underscore. Your wrapper needs both branches.